**Questions and answers: how T. Rowe Price governs its use of Claude**

*Under what structure does the investment firm T. Rowe Price run Claude?*
It runs under an AI leadership model that the firm announced in August, before the Claude expansion of September 10, 2026. The model places AI leaders within Investments and within Global Distribution.

*Which unit evaluates AI for the whole firm?*
That responsibility belongs to T. Rowe Price Labs, the firm's enterprise AI and data innovation hub. The leadership model charges it with both evaluating AI and scaling it firm-wide.

*Who owns an individual application?*
The business does. Ownership is one of three conditions that apply to each application. The other two are that it falls under the firm's standards for responsible use, and that it is designed to keep human judgment and accountability central to client outcomes.

*Does oversight come up in the work itself?*
Yes. In the area called multi-step processes, T. Rowe Price teams work with Anthropic's Claude Cowork on knowledge-intensive tasks in which consistency and oversight matter.

*What support is there for the firm's associates?*
T. Rowe Price's broader AI efforts, of which the Claude work is a part, cover training, talent development, and guidance on responsible use. These are intended to build associates' confidence in using AI while keeping human judgment and client focus front and center.